**Our firm counts unfunded commitments toward the alts target. Does that choice really matter to the alts brief, and will Claude know which way we do it?**

It matters: the alts-brief skill in Anthropic's Claude for Financial Advisors plugin says that counting unfunded commitment toward the target "materially changes the answer." Claude is told to say which basis it used when comparing alternatives with the target allocation, either net asset value (NAV) alone or NAV plus unfunded commitment, which is the committed amount not yet called. Unless you have already said which basis your firm uses, the skill has Claude ask that question in the close of the brief.